Developers who expect a lone `X-Webhook-Signature` header on Claude Managed Agents webhooks are assuming a format that Anthropic does not use. All deliveries do come with an HMAC signature, but the request carries a set of three headers. Their names are `webhook-id`, `webhook-timestamp` and `webhook-signature`, and they accompany every POST that Anthropic sends to the endpoint.